**Status `! Needs authentication`**

`! Needs authentication` appears in the output of `claude mcp list`, the Claude Code command that shows each configured Model Context Protocol (MCP) server with its connection status. This indicator means Claude Code can reach the server, but credentials are still missing. The server needs either a sign-in through the browser or a token passed with the `--header` option.

```bash
claude mcp list
```